**What's the smallest JSON body I can send to add a domain rule to a Claude Tag Bundle?**

Two fields are enough for the Claude API's beta Create Bundle Domain endpoint (`POST /v1/organizations/claude_tag/bundles/{bundle_id}/domains`): `action` and `match`.

```json
{
  "action": {"type": "allow"},
  "match": {"hosts": ["example.com"]}
}
```

`action` is an object rather than a plain string, and its `type` is `"allow"` or `"block"`. `match` describes the requests that the rule covers, and `hosts` is an array even for a single host. The other `match` fields, `methods`, `path_patterns`, and `ports`, are optional. For an allow they default to `GET`, `HEAD`, and `OPTIONS`, every path, and `[443]`. For a block they default to every method, path, and port.